**Timeline: from run sheet to follow-up in payroll-prep**

This sequence traces the later stages of a payroll run under the payroll-prep skill in Anthropic's small-business plugin.

**Choosing the format.** Claude looks up the `Output preference` recorded in the owner's `## Business context` block. Markdown is never the fallback. The default is a visual artifact, and an owner who chose "Best for skill" gets it too, because this sheet is approved one person at a time.

**Rendering the sheet.** The artifact is a house-style HTML page. Three stat tiles give headcount, total gross and cash leaving the account. Below the level of totals, each employee has a row with hours and pay set in tabular-nums and a pill for each flag. Any blockers Gusto reports are explained in a separate plain-English panel.

**Comparing periods.** The skill tells Claude not to skip the comparison with the prior period, and it calls a large move with no explanation the most useful warning available.

**Reviewing flags.** Flags stay attached to the people they affect instead of disappearing into a summary. The owner makes a separate decision for each person and each issue.

**After the run.** With the run staged, flags resolved and the books entry posted, Claude may suggest next steps. If cash was the worry going in, `/plan-payroll` runs the forecast and the invoice chase ahead of the next run. `cash-flow-snapshot` shows what this run does to the next 30 days, and `/tax-prep` fits when quarterly estimates or 1099s are coming due. The limit is three offers, and anything the owner already declined that session is skipped.